Two teammates compare failed Claude Code installs over chat. The one on Linux got a note about running out of memory, and the one on a Mac got the same exit code, 137, with no such note. Both outputs are as designed. Whenever a signal terminates the `claude install` step, the install script prints `Installation was killed before it could finish (exit code <N>)`, filling in the actual code.

The out-of-memory explanation is added in a single case: exit code 137 on Linux, where it means the process received SIGKILL, usually from the kernel's out-of-memory killer on a low-memory host. The script leaves the explanation out for 137 on macOS and for every other fatal signal. The Linux user should free memory and rerun the installer, while the Mac user should open a GitHub issue with the operating system and full installer output.